**`BaseHookInput` in the Python Agent SDK**

`BaseHookInput` is a `TypedDict` in the Python Agent SDK (`claude-agent-sdk`) that defines the fields present in all hook input types. A hook input is the dictionary passed as the first argument to a hook callback. Three of the base fields are required strings: `session_id` identifies the current session, `transcript_path` is the path to the session transcript file, and `cwd` is the current working directory.

```python
class BaseHookInput(TypedDict):
    session_id: str
    transcript_path: str
    cwd: str
    permission_mode: NotRequired[str]
    prompt_id: NotRequired[str]
    effort: NotRequired[HookEffort]
```